Running a Code session in Claude Desktop at the highest effort level with dynamic workflows turned on became a single choice on 2026-06-05. Version v1.11187.4 put that combination on the effort slider, the control used to set a session's effort level. The new option on the slider was named Ultracode.